"Ask each time" is the voice sharing mode in Claude for iOS and Android (Free, Pro, Max, and Ultra plans) in which the user decides about each recording on a card shown after some conversations. Anthropic holds the recording temporarily, usually for less than a day, until the user decides. Tapping "No thanks" deletes it. If no card appears, the recording is deleted as well, unless the user has chosen the other mode, "Always allow." Only audio the user chooses to share is kept.